A Slack administrator in Berlin generated a code at the end of his day and left it for the Claude organization's Owner in Denver. By the time she tried it hours later, it no longer worked.

They were setting up Claude Tag, which puts Claude in a team's Slack channels on Team and Enterprise plans. A Slack workspace admin installs the app and generates the pairing code; on Enterprise Grid, a Grid org admin also qualifies. That code is single-use and expires 15 minutes after generation. The fix is to pick a time when both people are online, generate the code then, and have the Owner use it within those 15 minutes. If one person is both the Slack admin and the Owner, no coordination is needed, since the two roles can be held by the same person.